Hana runs the systems for a small library and has just started her catalogue MCP server over HTTP for the first time. The terminal shows `Uvicorn running on http://127.0.0.1:8000`. She isn't sure whether that is the address to give Claude Code, or whether she can send it to the front desk.

For a server built with the MCP Python SDK and running on the Streamable HTTP transport, the URL is that address plus `/mcp`, the SDK's default path. The `127.0.0.1` part is her own computer, which also goes by the name localhost, and 8000 is the SDK's default port. The full URL is therefore:

```plaintext
http://localhost:8000/mcp
```

Claude Code on Hana's machine can connect to it. The front desk can't, because only programs on that same computer can reach the URL.